**Q: As far as I can tell, Qonto customers are limited to the agents Qonto built into its app and can't hook their account data up to Claude themselves. Is that so?**

No. Qonto offers a Model Context Protocol (MCP) server, which lets customers connect their own Qonto data directly to Claude and build their own tools. According to Qonto, some customers made subscription-audit dashboards to cut what they don't use. Within weeks of launch, one user pulled his transactions, balances, labels and invoices into Claude, sorted flows across eleven business categories, and built live cash, burn and runway indicators. Sophie Cornay of Qonto's AI Lab described another user whose meeting transcript goes directly to Claude, which creates a quote on Qonto that is sent to the client.